**Does self-hosting the sandbox make Managed Agents zero-retention?**

Trying to understand the retention terms. Someone told me Claude Managed Agents counts as Zero Data Retention as soon as you self-host, and that transcripts disappear when a run finishes. True?

**Answer:** The exception is narrower than that. Claude Managed Agents (beta) is not currently eligible for Zero Data Retention (ZDR). The one exception is self-hosted Managed Agents under Legacy ZDR, so both conditions must apply. Managed Agents is also not currently eligible for HIPAA Business Associate Agreement (BAA) coverage.

The claim about transcripts is wrong. Sessions are stateful resources, and a transcript persists until you delete it. Archiving a session keeps its history too.